The add-on for Claude's Blender connector is installed by dragging one link into Blender twice. Open the Blender MCP Server page in a browser alongside Blender; MCP stands for Model Context Protocol, the open standard the connector is built on. Drag the page's install link into the Blender window, and allow the prompt to add the lab extension repository. Then drag the same link in a second time, which installs the add-on.